**Three things a caller can do with memory versions on Amazon Bedrock**

Listing a memory store's versions, retrieving one version and redacting one version are the three actions available for memory versions on Amazon Bedrock. The first two are GET requests and the third is a POST request. Each begins with the same base path, in which `{memory_store_id}` is the store's ID:

```
/anthropic/v1/memory_stores/{memory_store_id}/memory_versions
```

The Claude API reference names them List Memory Versions, Retrieve a Memory Version and Redact a Memory Version. Together they make up the beta Memory Versions API for Amazon Bedrock.